Mei, a logistics analyst, attaches a shipment report and a photo of a whiteboard to a chat in Excel. Claude discusses both, yet it never runs any code on them, and she wonders whether the files reached Claude at all.

The explanation may be an organization setting. For Claude for M365 users signed in with a Claude account, the add-in consults the organization's Claude settings. If those settings turn off "Code execution and file creation", or the add-in can't read them, the add-in does not upload attached files and Claude does not run code on Anthropic's servers.

The contents still leave her laptop. The add-in reads the files on the device and sends what Claude reads from them, along with attached images, to the model endpoint, the service that produces Claude's replies. That is how Claude can talk about her report and see the whiteboard photo although the add-in did not upload the files.